A `tool_use` stop reason on a Claude Messages API response normally comes with a tool call, but in rare cases the response contains none. A manual tool-use loop in the Claude Go SDK then has no results to return. It should leave the loop at that point instead of posting a user message with nothing in it.

```go
if len(toolResults) == 0 {
    break
}
messages = append(messages, anthropic.NewUserMessage(toolResults...))
```